To print the issuer URL of a self-managed Kubernetes cluster, fetch its OIDC discovery document and pull out the `issuer` field with `jq`:

```bash
kubectl get --raw /.well-known/openid-configuration | jq -r .issuer
```

For Workload Identity Federation (WIF) with the Claude API, the component that this URL identifies is the cluster's own API server. Check first whether SPIRE is running, because in that case the WIF with SPIFFE setup is the right one and the issuer is the SPIRE OIDC Discovery Provider.